**Why would an AI policy need its own monitor? And do the two modes of policy-monitor in claude-for-legal produce different kinds of output?**

The policy-monitor skill in Anthropic's ai-governance-legal plugin argues that AI policies drift from practice faster than almost any other policy document. It gives three reasons: the field moves quickly, use cases multiply, and every approved AI impact assessment (AIA) or triage result is a new commitment that the policy may not have caught up with.

As for the output, the skill says it is always the same: "here's the gap, here's the suggested language." That holds whether it crawls the outputs folder weekly in sweep mode or answers a direct query about a practice that a team is about to start.